A DevOps engineer at a dental clinic chain runs a nightly job that sends appointment reminders from a Zoom mailbox. No one is present to log in, so the server must obtain its own credentials.

For the Zoom Mail REST API, the Zoom Mail reference in the partner-built Zoom plugin for Claude (Anthropic's knowledge-work-plugins repository) shows Server-to-Server OAuth. The server posts to `https://zoom.us/oauth/token` with a Basic `Authorization` header made from base64-encoded `clientId:clientSecret`, a form-encoded content type and the client credentials grant:

```javascript
async function getAccessToken() {
  const response = await fetch('https://zoom.us/oauth/token', {
    method: 'POST',
    headers: {
      'Authorization': 'Basic ' + btoa(`${clientId}:${clientSecret}`),
      'Content-Type': 'application/x-www-form-urlencoded'
    },
    body: 'grant_type=client_credentials'
  });
  const data = await response.json();
  return data.access_token;  // Valid for 1 hour
}
```

The returned `access_token` is valid for 1 hour, so last night's token will have expired and each run needs a new one.